Name collisions are the security concern when adding extra parameters to a request in the Anthropic Python SDK. If an extra value shares its name with a documented parameter, the extra value wins, which means data you don't trust could replace something your code set. Restrict these values to trusted input. The rule covers all three options for sending them: `extra_query`, `extra_body`, and `extra_headers`.